# Modeling a Claude API tool loop as three states

An agent loop that offers Claude both server tools (executed by the API) and client tools (executed by your code) can be described as a small state machine driven by `stop_reason`.

**State 1: your tools are needed.** `stop_reason` is `tool_use`. Append the response as an `assistant` message, run the client tools, append a `user` message holding their `tool_result` blocks, and send the request with the same `tools`. The transition is identical whether the turn has only client `tool_use` blocks or also has an unrun `server_tool_use` block.

**State 2: the server loop is suspended.** `stop_reason` is `pause_turn`. Send the assistant content back exactly as received, again with the same `tools`, plus the `container` ID if the response included one. A continued turn can pause again, so cap the repeats. Requests that enable Resumable Messages (beta) continue with the resumption token.

**State 3: nothing is owed.** Any other stop reason, such as `end_turn`, leaves the loop. A turn with only server tool calls normally has its result blocks present already and needs no `tool_result` from you. If such a turn comes back suspended, it belongs in state 2.

No fourth state combines the first two. A paused response never has a client `tool_use` block waiting, and a response with a waiting client block is never labeled `pause_turn`.

States 1 and 2 can both contain a server tool call that has not run. The loop does not have to trigger it: on either path, the API executes the pending tool at the start of the next request.

The machine's only memory is `messages`, which grows by appending. A mixed exchange is stored as assistant, user, assistant, in arrival order, with no merging or rearranging, and later requests carry all of it.